**Q: Canopy build plan: modal and side panel specs?**

In the Canopy build plan (`prompts/canopy/BUILD_PLAN.md`, the specification for a JIRA-like app in Anthropic's archived `riv2025-long-horizon-coding-agent-demo` repository), modals sit on an `rgba(0, 0, 0, 0.5)` backdrop. They have a white background, a 12px border radius and 24px of padding. Three maximum widths are defined: 500px for small, 680px for medium and 900px for large. A modal opens by fading in while scaling up from 0.95, over 200ms.

Slide panels are 680px wide, the same as a medium modal's maximum. They slide in from the right over 250ms with ease-out timing, and on closing they slide out over 200ms with ease-in timing.